**Briefing: how the Zoom plugin describes Windows Meeting SDK architecture**

**What it is.** The Zoom plugin is a partner-built Claude plugin in Anthropic's knowledge-work-plugins repository on GitHub, made for planning, building and debugging Zoom integrations. Its architecture guide for the Zoom Windows Meeting SDK reduces feature work to one routine, called the "Universal Formula".

**The main claim.** The guide states that a single five-step pattern works for all 35+ controllers, the objects through which an app uses features such as audio or chat. A developer reads the header file to find `I[Feature]Controller` and `I[Feature]Event`, then implements a listener that inherits `I[Feature]Event` with all its methods. The remaining steps are to get the controller from `meetingService->Get[Feature]Controller()`, register with `controller->SetEvent(new YourListener())`, and call controller methods.

**How it scales.** Real bots, the guide says, typically use multiple controllers. Its `SetupAdvancedBot()` example draws the audio, video, chat, participants and recording controllers from the same `meetingService` inside one function.

**An exception to the routine.** Registration is not always needed, since some features work with no event listener. An app that only sends chat messages, and never receives them, can call `SendChatTo()` on `IMeetingChatController` without `SetEvent()`:

```cpp
chatCtrl->SendChatTo(L"everyone", L"Hello");
```

**A convention to know.** Passing 0 as a user ID often refers to the app's own user. On the audio controller, `audioCtrl->MuteAudio(0, true)` mutes oneself, whereas `audioCtrl->MuteAudio(userId, true)` targets one particular user.